Reviewing a deployment, a security engineer named Ilya sees that the company's token script is root-owned and concludes that everything it executes is protected as well. The script calls another command-line tool and imports a few modules.

The conclusion goes too far. For organizations that manage Claude Code in the terminal from the Enterprise Admin Console, Claude Code checks the **Helper script** and the **OTLP headers helper script** before running them. On macOS and Linux that covers the script, its `#!` interpreter, files named in arguments, and the folders above them; on Windows it covers only where the files are installed.

Two things fall outside the checks: programs that the script starts, and code that the interpreter loads from the developer's folders. Ilya has to review the called tool and the imported modules himself.